**Claude Platform on AWS, Legacy ZDR arrangement, setting up through the Console. I planned to edit our current workspace to add the EFS bucket. Good plan?**

Use a new workspace instead. On Claude Platform on AWS, an organization with a Legacy Zero Data Retention (ZDR) arrangement sets up customer-owned storage in the Claude Console by creating a workspace and selecting the **Enterprise Frontier Safeguards** card and the bucket as it creates that workspace.

The bucket needs to pass **Test setup** first. Check the Anthropic organization you're in as well, because selecting the bucket ties it to that organization, and you should treat the tie as permanent. Enterprise Frontier Safeguards (EFS) is in beta.